A grant writer at a community theater, Rosa, has an agent draft funding summaries that get graded and revised automatically. She notices it stops after only a few rounds, and she would like it to keep trying longer on difficult drafts. Her first idea is to allow fifty rounds.

Fifty is over the limit. In the `anthropic_beta_deployment` resource of the Anthropic Terraform provider, the `user_define_outcome` initial event, which gives a new session a task and a way to grade it, has `max_iterations`: the number of eval→revision cycles before giving up. The default is 3, which is why her runs ended early, and the maximum is 20.

```terraform
user_define_outcome = {
  description    = "Draft a one-page funding summary."
  max_iterations = 20
}
```

Twenty cycles is as many as Rosa can request.